**Claude Opus 4.6 and the interleaving beta**

`claude-opus-4-6` ignores `interleaved-thinking-2025-05-14`, the Claude API beta that, on models where it works, lets extended thinking (`budget_tokens`) resume after tool results. Including the beta in a request to this model changes nothing. For thinking between tool calls on Claude Opus 4.6, use adaptive thinking, selected by `thinking.type` set to `adaptive`.